**An honest "we don't do that" beats silence**

In a small market, an unanswered inquiry can turn into a review complaining that nobody replied, while a thirty-second honest reply can produce a referral. One sample reply reads: "Straight answer: commercial kitchen refrigeration isn't something we're certified for. Basin Cooling handles this — ask for Teri, tell her I sent you." Owners consistently report referrals flowing back from this practice, according to the gotchas file that contains the sample. That file belongs to speed-to-lead, the skill in Anthropic's Small Business plugin that directs Claude to answer out-of-scope inquiries.